**Q: What's the fallback if the Design canvas fails in `k12-lesson-plan-creation`?**

Word files. The skill's `rendering/claude-artifact.md`, part of Anthropic's anthropics/k12-teacher-skills repository, covers two failures: Claude can't create the canvas, or it can't write to it. In either case Claude makes every document in the lesson a Word file by following `rendering/docx.md`, and it doesn't mention a canvas. The canvas is what would otherwise hold the lesson's printable US-Letter pages. Before concluding that the canvas can't be written to, Claude is supposed to load the second tool that reading and writing canvas data may require, so the Word route applies only after that check.